Two patches landed in a podcast-script writing tool that uses Claude Fable 5.1 on the Claude API. Both stopped the app from altering earlier history, but the quality eval score moved after the second. The developer must decide what stays.

Both patches target preserved thinking, under which `thinking` blocks remain valid only if the history before them is unchanged. The pair diff, `prefix_diff.py` run on the requests where a conversation first broke, prints an attribution line for each edit. A fix whose line goes to MATCH is kept, which settles the first patch. The second cleared its line but moved the eval, and the rule for that case is to record the result and revert the diff. The exception is a change made for safety, which is recorded and stays.